**Opening another directory to Claude Code without touching settings**

Sometimes a task needs a neighboring folder and changing a settings file isn't worth it. Claude Code can take the extra directory at the moment you launch it, so access is granted at runtime. For a developer in `packages/api/` who needs the `shared` package next door, the launch command is:

```bash
claude --add-dir ../shared
```

The flag that does this is `--add-dir`, and the `/add-dir` command is a second way to add a directory.